**Troubleshooting: materials made with AI do not fit together**

*Symptom.* You have produced slides, a study guide and a quiz with an AI assistant. Each came quickly, but they do not build on one another or reflect how you teach.

*What to check.* Look at whether each material began in a blank conversation. Lesson 4 of Claude Academy's AI Fluency for Educators course teaches that established context makes each new workflow better than starting fresh. In that course, Description (one of the 4Ds, with Delegation, Discernment and Diligence) has two parts when you create materials: use the course context already built with the AI, and add the specific requirements of the new material.

*Fix.* The lesson's Creating Learning Materials exercise, estimated at 50 minutes, gives two ways to carry context forward:

- Keep working in the course (re)design conversation you had in lesson 2.
- Output a summary of that conversation and use it as the input for a new one.

You can also share the course's video transcripts, found under Lesson resources, with your AI partner. Once the context is in place, describe what is particular to the material you want next.

*Adjust the measure of success.* Speed alone is the wrong test. The course acknowledges that this approach saves time, but it locates the real transformation in quality: materials that build coherently, align with objectives and embody your pedagogical vision. One of the lesson's reflection questions serves as a check after the fix: how did these materials build on and reference each other?